Bidding on an online auction site closed in a rush, and the engineer behind its Claude-powered listing Q&A wants to see that half hour minute by minute.

The Usage and Cost Analytics API (beta) does this with its optional `time_bucket_width` parameter. The accepted values are `1m`, `1h` and `1d`. Each combination of grouped dimensions is divided into UTC buckets of that width, and a row's `starting_at` and `ending_at` then mark its bucket's edges. In the Python SDK, which supplies the beta header:

```python
client = anthropic.Anthropic()

rows = client.beta.organization.analytics.usage.list(
    starting_at="2026-09-05T19:30:00Z",
    ending_at="2026-09-05T20:00:00Z",
    time_bucket_width="1m",
)
```

Fewer than thirty rows may come back. A bucket without usage or cost yields no row at all, rather than a zero. For a recent bucket, a missing row can also mean that its data hasn't arrived yet.